**A value like "10:30" got chopped, and "Note" showed up as a field. How should the parsing go?**

*I extract meeting details through the Claude API with citations on, and I already have whole lines with their citations attached.*

Split at the first colon only, trim both halves, and filter. Lines with no colon are skipped, and so are names you never requested, such as a closing note. Finish by confirming that each field has a value and at least one citation, because the Claude API guarantees neither. In Python, with each line as a dictionary of `text` and `citations`:

```python
def parse(lines, fields):
    found = {}
    for line in lines:
        if ":" not in line["text"]:
            continue
        name, value = (s.strip() for s in line["text"].split(":", 1))
        if name in fields:
            found[name] = (value, line["citations"])
    incomplete = [f for f in fields if f not in found or not all(found[f])]
    return found, incomplete
```